The streaming call in the Anthropic SDKs goes by `.stream()`, with five languages using another name:

| SDK language | Streaming call |
|---|---|
| Java | `.createStreaming()` |
| C# | `.CreateStreaming()` |
| Go | `.NewStreaming()` |
| PHP | `->createStream()` |
| Rust | `.create_stream()` |

Whatever its spelling, the call keeps the HTTP connection to the Claude Messages API alive with server-sent events.